`TryPickMessageStop` does not exist on `RawMessageStreamEvent`, the streaming event type in the Claude API C# SDK. The method to call is `TryPickStop`. TryPick method names on this type drop the `Message`/`Raw` prefix, so the word `Message` is absent from the name, just as it is in `TryPickStart` and `TryPickDelta`.